The analyzer prompt, in hill-climbing a Claude-powered app on an eval, briefs the subagent that reads transcripts and proposes the next change. It supplies the current artifact being iterated on, the train-split rows of `results.jsonl` with each case's full `grade` dict, and the corresponding transcripts. It states the target metric and whether higher or lower is better, the guardrail metrics that must not regress, the off-limits list and the metric's noise floor. It also tells the analyzer not to reference test cases.